`result.type` is the field that states how a single request in a Claude API Message Batch turned out. It appears inside the `result` object, a `BetaMessageBatchResult`, on each line of the `.jsonl` file streamed by the Retrieve Message Batch results endpoint. The field takes one of four values: `"succeeded"`, `"errored"`, `"canceled"` or `"expired"`. Each value corresponds to a different variant of the result object.